**Organization settings > Claude Tag**

Organization settings > Claude Tag is the place in claude.ai where an organization owner edits the same six settings that the Claude Tag API (beta, for Claude Enterprise organizations only) exposes. A channel's page there uses its own labels:

| API setting | Label in claude.ai |
| --- | --- |
| `enabled` | Enable Claude Tag in this channel |
| `instructions` | Channel instructions |
| `model` | Model |
| `environment_id` | Environment |
| `guest_policy` | How should Claude work in channels with guests |
| `reply_mode` | How Claude participates |